**Pre-release checklist for Rust services that use the Files API**

Run through these items before shipping code that moves files to and from the Claude API with Anthropic's Rust SDK.

1. **The entry point is `client.files()`.** Every file operation starts there. If someone added a beta header for the Files API, it can come out, because none is required.

2. **Each call uses one of the five method names.** They are `upload`, `download`, `list`, `retrieve_metadata` and `delete`. A call on the files client with some other name deserves a second look.

3. **The media type is set on the `Upload`.** An `Upload` is the value given to the `upload` method, and its media type is declared by chaining `.content_type(...)` onto it. For a PDF on disk the line reads:

   ```rust
   let upload = Upload::from_path("report.pdf").await?.content_type("application/pdf");
   ```

4. **Files that Claude created are saved with `download` and `save_to`.** Both steps are awaited:

   ```rust
   client.files().download(file_id).await?.save_to(path).await?
   ```

5. **The service decides where a download lands.** `save_to` overwrites whatever is at `path`. Trace where that variable gets its value and confirm that your own code picks it. A path taken from the downloaded file's own name fails this check, since the write would replace any existing file of that name. A service that keeps `notes.txt` in its working directory, for instance, would lose it if a downloaded file with the same name were saved there under its own name.